**Five mistaken beliefs about Claude Models on Google Cloud (Anthropic managed)**

**"Anyone who can open the Claude Console can enable HIPAA readiness."** Enabling it takes the `roles/claude.admin` IAM role. The organization must also have active negotiated pricing with Anthropic and no zero data retention (ZDR) arrangement.

**"The HIPAA compliance card shows up as soon as our pricing starts."** It may not. Once negotiated pricing has taken effect, the **HIPAA compliance** card can need a day or more to appear in the Claude Console. If it stays missing, or if the organization falls short of the requirements, the people to contact are your Anthropic account representative or the [Anthropic sales team](https://claude.com/contact-sales).

**"Our organization has ZDR, so we can add HIPAA readiness to it in the Console."** The Console route calls for an organization without ZDR. A company whose organization has ZDR sets up a separate organization in another Google Cloud project, and that second organization needs active negotiated pricing too.

**"We can switch HIPAA readiness on as a trial."** There is no way back through an administrator. The configuration is permanent after it's enabled.

**"The SDK's self-hosted worker runs anywhere Claude Managed Agents does."** Self-hosted sandboxes (beta) are available on Claude Models on Google Cloud (Anthropic managed), but the ready-made workers aren't compatible with it. That holds for the `ant` CLI and for the Python, TypeScript and Go SDKs. You implement a worker yourself, have it call the Environments Work endpoints directly, and grant it the IAM roles and permissions that environments require.